Permission levels and the service account are among the issues that an API call integration with project-based configuration is meant to solve, according to Data Scientist Dr. Marwan Sherri. He said that his company needs such an integration to launch anything through Google Cloud. Because the company was an existing Google Cloud user, its safety audit solution powered by Claude was developed and deployed faster, as Anthropic reports in its case study on that company, AES.